`k12-check-for-understanding` is a math-only skill in Anthropic's anthropics/k12-teacher-skills repository. Its scope takes in arithmetic, fractions, ratio and proportion, geometry, algebra, functions, statistics and probability, calculus and CCSS-M codes. For ELA, science or social studies, it tells Claude to set the skill aside and help as it normally would, without naming the skill to the user. If the subject is ambiguous, Claude is told to ask in Step 1, the skill's clarifying step.